**The Managed Agents security check runs inside Claude Code, so I assume Anthropic lists Claude Code as its account type in the changelog?**

No. Anthropic's changelog entry for this security check gives the account type as API. Claude Code is the place where you run the command, which is a separate detail from the account type field.

The entry, titled "Check a Claude Managed Agents agent against our security guide with one command", covers this command:

```
/claude-api managed-agents-secure
```

It compares a Claude Managed Agents agent's settings with Anthropic's published security guide and reports the settings to change, for use before the agent goes to production.